**Q: I spotted `AnthropicGoogleCloud` in a repo I just joined. What is it for, and will every Claude feature work through it?**

`AnthropicGoogleCloud` is the SDK client for Claude Models on Google Cloud (Anthropic managed). Not every feature works there, and the unsupported ones are documented, so read that list before you plan new work in the repo. The page to open is `https://platform.claude.com/docs/en/build-with-claude/claude-models-on-google-cloud/anthropic-managed.md`. It shows the client for each language, so you can find the version matching your codebase. It also explains the credentials that the client needs and the settings that it takes, which helps when you are getting the project running on your own machine.